An overhead of 589 tokens under a `tool_choice` of `any` or `tool`, and 497 under `auto` or `none`, points to Claude Opus 4.6 or Claude Sonnet 4.6 on the Claude API. The pair 588 and 496 identifies Claude Opus 4.5, Claude Haiku 4.5 or Claude Sonnet 4.5, the last of which is retired everywhere other than Amazon Bedrock (bedrock-runtime). These tokens belong to the tool use system prompt, which the API adds to enable tools, and the counts apply with one or more tools supplied.